**The `display` setting for Claude adaptive thinking on Amazon Bedrock**

`display` is a key in the thinking configuration that controls whether Claude's reasoning text is returned. Current models such as Claude Opus 5 and Claude Sonnet 5 omit the reasoning text unless it is requested, and setting `display` to `summarized` makes it visible. In Python code for Amazon Bedrock, the key goes beside `"type": "adaptive"`, which selects adaptive thinking, the mode in which Claude chooses how much to reason:

```python
additional_model_fields["thinking"] = {
    "type": "adaptive",
    "display": "summarized"
}
```